Customer reviews for a camping-gear shop pile up faster than staff can read them. The shop's only developer wants a Claude agent that boils them down, defined in the smallest file that could work.

With `ant apply` (CLI 1.30.0 or later), that is one Markdown file, `agents/summarizer.md`:

```markdown
---
name: Summarizer
model: claude-opus-5-6
---

You are a helpful assistant that writes concise summaries.
```

The frontmatter, the block between the `---` lines, holds the agent's configuration, here a name and the model `claude-opus-5-6`. The prose below it becomes the agent's `system` prompt. No field declares the resource kind: `ant apply` infers that the file is an agent from its path, the `agents/` directory.

```bash
ant apply agents/summarizer.md
```

In an interactive terminal, the command prints its plan and waits for approval before creating the agent.